krea-motion, a skill in the Krea plugin for Claude, is meant for product, brand, and marketing motion. It covers animating a product still, render, logo, or mark, as well as reveal films and web and PDP loops. Its description excludes anime, character, and narrative animation and points to krea-generate, another skill in the plugin, instead.